"Time matters here: do not spend time that can be avoided, and the earlier a correct result is obtained, the better." That single sentence is how a Claude Cookbook example gives a lead agent and its helper agents a sense of urgency. It was picked from several phrasings tried, as an acceptable trade between speed and answer quality. In the Python multi-agent latency notebook, which defaults to `claude-fable-5-1` and is not fully tested on Claude Opus 5 or earlier, it goes at the end of the lead's task and of every helper's brief, once each. The constant's name is `TIME_MATTERS`.

```python
time_matters = TIME_MATTERS if latency_pressure else ""
```